An analytics company has finished setting up prompt caching for its Claude API workloads and asks what to do next without hurting quality. Much of its traffic runs with nobody watching: a weekly report job, evaluation runs, and a backfill that labels old survey answers.

For unattended agent work of this kind, batch processing is the second-largest free cost lever after caching. A free lever lowers the bill without lowering output quality, whereas reducing effort or changing models exchanges intelligence for cost. Batch processing handles requests asynchronously and takes 50% off every token, cache reads and writes included.

The company should move evaluation runs, backfills and scheduled jobs into batches before trying the tradeoff levers, and leave caching on. Each job must tolerate results arriving within a 24-hour window and work as single-shot requests, because a batch has no mid-batch tool loop.